# Code review: a detach script for an EFS workspace

The pull request below uses the Python SDK and the Admin API to detach a customer-owned Google Cloud bucket from a workspace on Enterprise Frontier Safeguards (EFS, in beta). Customer-owned storage holds the workspace's Sealed Safety Data in the organization's own cloud account.

```python
client = anthropic.Anthropic()

workspace = client.beta.organization.workspaces.update(
    "wrkspc_01AbCdEfGhJkLmNpQrStUvWx",
    inference_data_privacy={
        "safeguards_storage": {"type": "internal"},
    },
    betas=["efs-2026-10-01"],
)
```

**Comment 1: set human review.** If this workspace has Anthropic Human Review off, Anthropic can refuse the request. Use this value instead:

```python
inference_data_privacy={
    "safeguards_storage": {"type": "internal"},
    "human_review": {"type": "enabled"},
},
```

**Comment 2: check the organization policy first.** A policy that requires customer-owned storage, or one that requires Anthropic Human Review to be off, can make this call return `workspace_policy_violation`. Someone has to change such a policy before the script runs.

**Comment 3: read the result.** The returned object exposes the new value at `workspace.inference_data_privacy.safeguards_storage.type`. Print it after checking that `inference_data_privacy` and `safeguards_storage` are present.

**Comment 4: state the consequence in the description.** Putting `safeguards_storage` on `internal` means that the workspace leaves EFS. Its new Sealed Safety Data then goes to Anthropic-managed storage once the change is in effect, unless the workspace returns to Legacy ZDR (Zero Data Retention). On Claude Models on Google Cloud (Anthropic managed), using EFS again after selecting **Legacy ZDR** means creating a new workspace on the **Enterprise Frontier Safeguards** card.